A developer building a booking assistant for a yoga studio wrote one request, ran the tool that Claude asked for, sent back the result, and printed the reply. It worked for "book Tuesday's class." It broke on "book Tuesday, then add a follow-up session," because the second reply asked for another tool and the program had no step left to handle it.

What this program lacks is an agentic loop on the Claude API. Real tasks often take several tool calls: Claude might create an event, read the confirmation, and then create another. Code written for exactly one call does not cover those tasks.

An agentic loop keeps running the requested tools and feeding the results back for as long as the response's `stop_reason` is `"tool_use"`. In the Anthropic Python SDK it is a `while response.stop_reason == "tool_use":` block that ends each pass with a new `client.messages.create` call.